# Worked example: allowing an SSH host and its jump host in Claude Desktop

A developer starts a Claude Desktop SSH remote session to a build server and gets the card "Your organization doesn't allow this SSH connection". The setting behind this card is `sshHostAllowlist`, the organization's list of permitted SSH hosts. The error is raised if the list is unset, empty, or missing the host or one of its jump hosts, and the card's details identify the case. The developer's connection test shows the same problem in other words: "Your organization's settings don't allow this connection".

**First attempt.** The administrator finds that the allowlist contains only the short alias that the developer types. An alias alone doesn't allow the host. The entry has to be the `HostName` to which the device's `~/.ssh/config` resolves the host, so the administrator adds that name.

**Second attempt.** The card returns, and its details now read:

```text
SSH host "bastion.corp.example.com" is not allowed by your organization's managed settings. It is a jump host on the way to "build01".
```

A jump host is an intermediate host that the connection passes through. The first name in the message, `bastion.corp.example.com`, is the one being blocked. Anthropic's guidance on jump hosts and the allowlist carries a warning that the administrator reads before making this change. The administrator then adds `bastion.corp.example.com` to `sshHostAllowlist`.

**If the edits seem to have no effect.** The device may be using a different allowlist from the one that was edited. Two checks apply: which configuration source supplies the allowlist to that device, and whether the device moved to an admin console organization.